For a one-line view of a household's taxes before a client review, Anthropic's `/pre-meeting` skill reads from the estate platform for a stated tax year. The line covers filing status, adjusted gross income (AGI), taxable income, federal and state tax, capital gains, dividends, deductions, and both federal and state brackets in the form the platform supplied them. In the pre-meeting template of Claude for Financial Advisors, this line is labelled the tax snapshot.